A new DevOps hire at a game studio hears that "Anthropic runs the proxy" that stands between Claude Code sessions and outside services. He assumes there is nothing to deploy, even though the studio's sessions run on its own runners.

He has mixed up two separate things with similar names. Agent Proxy is run by Anthropic, and it serves Anthropic-hosted environments. The self-hosted Agent Proxy is a proxy that an organization runs in its own network, between the Claude Code sessions in a self-hosted environment and the services they call.

The studio uses a self-hosted environment, so the self-hosted Agent Proxy is the one that fits, and the studio has to run it. It is in public beta and needs Claude Tag set up. It checks requests with Anthropic and adds the organization's saved credentials to the ones that Anthropic allows.